**There's an older CA under Certificates on our Claude Enterprise MCP tunnel. Surely existing installs get a grace period if an Owner revokes it?**

They don't. The moment a certificate authority (CA) is revoked, requests fail on any install that still uses it. They keep failing until an Owner adds the CA again or you replace it.

For that reason, revoke a CA only after you find that no install uses it, and only when a step or fix calls for revoking. The check starts by printing the CA fingerprint of each install of the tunnel, so that an Owner can compare your list with what appears under **Certificates**. Research preview tunnels are covered on release 3.0.0 or later only.